**Wyatt: a briefing on the Claude marketplace plugin**

Wyatt is one of the plugins listed in the Claude marketplace on claude.com. Its listing is at https://claude.com/marketplace/plugins/wyatt, and it carries the label "Anthropic verified".

The listing describes the plugin in a single sentence: "Connect Claude to your Wyatt workspace to work with documents, tasks, context, and background agents." That sentence identifies the two ends of the connection and its purpose. Claude, Anthropic's AI model, is at one end. At the other end is the Wyatt workspace that belongs to the user. The purpose of joining them is to work with four things.

Those four things, in the order that the listing gives them, are:

1. Documents
2. Tasks
3. Context
4. Background agents

The name Wyatt therefore appears in two roles. It is the title of the plugin in the Claude marketplace, and it is also the name of the workspace that the plugin links to Claude.